Creating dashboards on demand is one of the uses of Claude that Anthropic's guide "The AI Investment Firm" describes for the front office. Portfolio managers ask Claude for interactive dashboards, which are built on the firm's connected data. The guide offers two examples: cross-asset moves around an event, and a roll-up of portfolio-company metrics.